Before looking at enum names, the lifecycle or smoke tests, a developer upgrading the Flutter Zoom Video SDK checks whether the Flutter wrapper's description of itself matches its contents. This means comparing the wrapper's version metadata and its changelog with the actual content of the package. The comparison is the first of five steps in the upgrade checklist on the Version Drift page of the partner-built Zoom plugin for Claude.